**Tools already hosted on a remote MCP server**

Sometimes the tools Claude needs are already exposed by a remote MCP server, for instance one that offers ticket search. The remaining question is how Claude reaches them. Running an MCP client of your own is not required on Claude Platform, because a built-in feature connects Claude to remote MCP servers so that it can call their tools. That feature is the MCP connector.